The `use-ruby-*` scripts in a Claude Managed Agents (beta) cloud sandbox change which Ruby version the current shell uses. They are on `PATH`, and an agent switches by sourcing the script for the version it wants. Ruby 3.1, 3.2, and 3.3 are installed, with 3.3 as the default behind the `ruby` command. Bundler and RubyGems are included for package management.